Token use climbs steeply at the top of the effort range on Claude Fable 5.2, where effort controls the model's thinking, tool calls, and turn time. One level past `high`, Anthropic's internal coding evaluations showed many more tokens spent for a slight rise in scores. That level is `xhigh`, and it is justified when your own measurements show a gain on your hardest long-running coding or agentic jobs. The level after it, `max`, spends many more tokens than `xhigh` does, and its turns are slow.